**I'm fairly new to Python. When printing Claude rate limit groups, I'd like the model names in parentheses after the group type, but some groups have no models. What's a tidy way?**

Build the label with a conditional expression. In the Rate Limits API, only `model_group` entries have a `models` list. For other group types, such as the `batch` group covering the Message Batches API, the field is `null`, so there is nothing to join.

```python
import anthropic

client = anthropic.Anthropic()

for entry in client.organization.rate_limits.list():
    models = f" ({', '.join(entry.models)})" if entry.models else ""
    print(f"{entry.group.type}{models}")
```

A model entry prints as, for example, `model_group (claude-opus-5-5, claude-opus-5-6)`, while the batch entry gets an empty string and prints just `batch`. Set `ANTHROPIC_API_KEY` to an Admin API key before running it.